Context and Caveats is the final part of the review generated by the metrics-review skill in Anthropic's Product Management plugin. It records three kinds of information: known data quality issues, events that affect comparability (outages, holidays and launches are the examples given), and metrics that should be tracked but are not yet being tracked.